A deploy script for a bakery's ordering assistant writes the seasonal menu notes into the agent's long-term files. The first run succeeded. The second run, with revised text for the same path, failed with a `409`.

The script calls `client.beta.memory_stores.memories.create` (Python SDK) on a Claude Managed Agents memory store, the collection of text documents that persists across sessions (public beta). `memories.create` does not overwrite. If the path is already occupied, the API returns `409` with `memory_path_conflict_error`, and the error includes `conflicting_memory_id`, the ID of the memory that holds that path.

That ID is what the script needs to replace the text, because changes to an existing memory go through `memories.update`:

```python
client.beta.memory_stores.memories.update(
    conflicting_memory_id,  # taken from the 409 error
    memory_store_id=store.id,
    content="Autumn menu: pumpkin loaf replaces lemon tart.",
)
```